**An older Opus model loses its speed option**

Devon, a freelance mobile developer, had the habit of switching on the quicker response option while working with Opus 4.7 in Claude Code. After an update in late July 2026, he wanted to know which models still offered it.

The option is fast mode, reached with the `/fast` command. Claude Code 2.1.219 (July 24, 2026) removed Opus 4.7 from fast mode. As of that release, `/fast` applied to two models, Opus 5 and Opus 4.8, so Devon needed one of them to keep using it.

The same release helped with his client's app, which calls the Claude API. It updated the claude-api skill to default to Claude Opus 5 and gave the skill a migration path from Opus 4.8.